**Code review: a bash tool loop written with the Anthropic Go SDK**

The pull request declares the Anthropic-defined bash tool (`ToolBash20250124Param`) for the Claude Messages API. After each response it runs this fragment, where `runLocally` is the author's own helper:

```go
for _, block := range resp.Content {
    switch v := block.AsAny().(type) {
    case anthropic.ToolUseBlock:
        out := runLocally(v.JSON.Input.Raw())
        messages = append(messages, anthropic.NewUserMessage(
            anthropic.NewToolResultBlock(block.ID, out, false)))
    }
}
```

**Approved: local handling.** Bash, like the text editor, is client-executed, meaning the `tool_use` block is yours to act on. Web search and code execution would differ, since both are server-executed.

**Approved: block access.** Response blocks are `ContentBlockUnion` values, and switching on `block.AsAny().(type)` is how the real variant is reached. The string from `v.JSON.Input.Raw()` is raw JSON, so `runLocally` should pass it through `json.Unmarshal`.

**Change requested: the assistant turn is lost.** Nothing records Claude's response in `messages`. Add `messages = append(messages, resp.ToParam())` before the tool calls are processed; `ToParam()` turns the `Message` into the `MessageParam` that history requires.

**Change requested: no stop-reason guard.** Run tools only when `resp.StopReason` equals `anthropic.StopReasonToolUse`. A different stop can leave a tool call cut off.

**Change requested: one message per result.** The arguments to `NewToolResultBlock` are in the right order: the tool use ID, the content, then the `isError` flag. However, `NewUserMessage` is variadic so that all results travel in a single user turn. Collect the blocks in a `[]anthropic.ContentBlockParamUnion`, then append `anthropic.NewUserMessage(toolResults...)` once, skipping the send if the slice is empty.